An admin credential that has served a fan-fiction site well for a year is refused as soon as the developer points it at a capability that the organization gained only recently. The same credential still authenticates, so the status is 403 Forbidden rather than 401.

The request was for Safety Cases. On the Safety Cases API, such a request needs a Console Admin API key (`sk-ant-admin01-...`) created while that API is available to the organization, and an earlier key gets a 403 error. The developer creates a new Console Admin API key now that the API is available and resends the request with it.

That fix is specific to requests for Safety Cases. A 403 on a flagged message read can have other causes and other messages, so the developer should read that response separately and not assume that the key's age explains it.